A newly created workspace, your bucket under both storage settings, an optional key of your own, and a single save: that combination enables EFS (beta) on Claude Models on Google Cloud (Anthropic managed). Make a new workspace regardless of how many exist, since setup calls for one and the Default Workspace is ineligible. Hold all requests until you reach the stage of checking your setup. The choices go in while creating the workspace if possible, or later on the Claude Console's Data retention page with that workspace selected (not an option with Legacy Zero Data Retention). Either way, you pick the **Enterprise Frontier Safeguards** card.